Lucía runs a small podcast studio and has a bot on a Linux machine that should capture the sound of her remote Zoom interviews. The bot joins the session, but the audio does not work.

The first thing to check is PulseAudio. The Zoom Video SDK for Linux requires it for its raw audio functions, and the video-sdk/linux skill of the Zoom plugin, found in Anthropic's knowledge-work-plugins repository, calls PulseAudio setup the most common issue. Installing the package is only part of the job, because the file `~/.config/zoomus.conf` must also be configured:

```bash
sudo apt install -y pulseaudio
mkdir -p ~/.config
echo "[General]" > ~/.config/zoomus.conf
echo "system.audio.type=default" >> ~/.config/zoomus.conf
```

These commands install PulseAudio, create the configuration directory, and write two lines into the file: `[General]` first, then `system.audio.type=default`.